Three study teams have emailed Marcus asking him to make Medidata available inside the company's Claude account. Marcus is the Organization Owner on their Claude Enterprise plan, and he has never added a clinical tool before.

On Claude Team and Enterprise plans, an Organization Owner adds the Medidata connector, which links Claude to a customer's Medidata platform data, in four steps:

1. Navigate to Admin settings > Connectors.
2. Click "Browse connectors".
3. Click "Medidata".
4. Click "Add to your team".

Individual users have their own procedure: they go to Settings > Connectors, find "Medidata", click "Connect", and follow the authentication instructions. Marcus can also tell the teams that Platform Help is open to all Medidata platform users, while Site Ranking is limited to subscribed customers of Medidata's Intelligent Trials/Study Feasibility application.